Positioning is revealed in sales calls where competitors come up, so those calls are worth finding when working out a company's brand. Company-specific value propositions and wording that repeats from one successful call to another are sought in the same pass. Together these make up the transcript search that the discover-brand skill runs on Gong, the conversation intelligence platform, within the Brand Voice plugin that Tribe AI made for Claude Cowork.